"Moved to Yellow because [reason]" is the kind of note that should accompany any change in a project's status color, recording what changed. The triggers differ by color. The first sign of risk is enough to call for Yellow (At Risk). Red (Off Track) comes when the person reporting has run out of their own options and needs to escalate. A risk that has merely paused does not justify Green (On Track); it must be resolved. These rules are from the stakeholder-update skill in Anthropic's product-management plugin.